**Q: Which credential for Managed Agents Update Session on Google Cloud (Anthropic managed)? My Anthropic API key?**

Anthropic's example call uses a Google access token instead. It obtains the token from your application default credentials with the `gcloud` command-line tool and passes it as a Bearer token:

```bash
-H "Authorization: Bearer $(gcloud auth application-default print-access-token)"
```

The header has the same form as in the direct call to `api.anthropic.com`, but the value differs. There the Bearer value is `$ANTHROPIC_API_KEY`, and here it is the output of `gcloud auth application-default print-access-token`. The request goes to `claude.googleapis.com`, with the project, the location `global` and the workspace ID in the path. Update Session is part of the Managed Agents beta, and the call includes `anthropic-beta: managed-agents-2026-04-01`.